**dd-checklist: IT / Technology Due Diligence**

Anthropic's dd-checklist skill, found in the private-equity plugin of the anthropics/financial-services repository, includes an IT / Technology workstream that applies to tech-enabled businesses. Its six items are technology stack and architecture, technical debt assessment, cybersecurity posture, data privacy compliance (with GDPR, CCPA and SOC2 named), product roadmap and R&D spend, and scalability assessment.